A company with a very large monorepo keeps machine images that already have it prepared. The developer-tools engineer wants Claude Code sessions for that repository sent to those images, and other sessions sent to a generic one.

In Claude Code self-hosted environments (public beta on Team and Enterprise plans), the `spawn-runner` hook, which the orchestrator runs once per spawn request, receives three variables for such routing:

- `CLAUDE_RUNNER_PRIMARY_REPO_URL` is the URL of the session's first git source, suited to picking a runner with that repository pre-warmed. It is empty when the session has no git sources.
- `CLAUDE_RUNNER_PRIMARY_REPO_REVISION` is that source's branch, SHA, tag or full reference name, and is empty when unspecified.
- `CLAUDE_RUNNER_REPO_SOURCES` is a JSON array of `{url, revision}` for all git sources, for routing on a secondary repository. It is empty when there are no sources.